**Q: Isn't Claude on Google Cloud basically marketed as a coding tool and nothing else?**

A: That is too narrow. Coding is one of four use cases that Anthropic names on its Claude on Google Cloud page, which describes running Claude models on Google Cloud's infrastructure. The full list is:

- AI agents
- Coding
- Customer support
- Financial analysis

AI agents come first on that list, and the page opens with the line "Build advanced AI agents with Claude on Google Cloud." Customer support and financial analysis round out the four alongside agents and coding.